Knowing either the host or the name of a federated connection is enough to locate it in Claude Tag's admin settings, because the search on the **Claude's connectors** tab matches both. An admin may then want to see what type of connection it is, among the four that federated agent access supports. That type is displayed on the connection's row in the connector's **Access from** table, under the column labeled **Credential**.